**Q: I generate code with the Claude API and a validator tells me automatically which outputs are broken. Paying for a high effort level on every job feels wasteful. Is there a cheaper arrangement?**

Yes, and your validator is what makes it possible. Run every job at a low effort setting (`output_config.effort`, on models that expose it), check the results, and send only the failures through again at a higher setting.

In Anthropic's coding runs, this two-pass approach held the pass rate of running everything at the higher setting, or slightly beat it, for a little over half the cost. That figure already counts the cheap attempts that failed. It is a directional result, so measure it on your jobs. The pattern needs a usable failure signal, such as tests, a checker or a validator. Account for the checker's cost and the doubled wall-clock time on failed jobs.